**Decision Guide: Does Legal Data Hunter Fit the Task?**

Legal Data Hunter is a Claude marketplace plugin for legal documents. The questions below compare common research needs with what its listing claims.

**Does the work cross several legal systems?** The listing says the plugin opens 23M+ documents from 160+ jurisdictions to Claude, and that all of this arrives through one MCP server, the connection that supplies Claude with tools.

**Is the starting point a citation?** Loose citations can be resolved, and the listing names three forms: ECLI, CELEX and case numbers.

**Is the starting point a topic instead?** Search uses hybrid semantic + keyword filters, so matching by meaning works together with matching by words.

**Is the complete wording needed?** The plugin can fetch full document text.

**Does the origin of the text matter?** Legal Data Hunter states that it relies on authoritative primary sources only and that its collection contains no scraped web copy.

**Which tools does Claude get?** The server provides seven:

- `search`
- `resolve_reference`
- `get_document`
- `discover_countries`
- `discover_sources`
- `get_filters`
- `report_source_issue`

A task that begins with a citation or a topic and ends with reading a primary legal text matches the three capabilities that Legal Data Hunter advertises: resolving, searching and fetching. The document count, the jurisdiction count and the sourcing policy are all claims made by Legal Data Hunter in its marketplace entry.